Using documents obtained through disclosure in England & Wales for a different matter, a different claim or a commercial purpose, without permission, is a contempt, according to a skill in Anthropic's claude-for-legal repository. Such documents are tied to the proceedings in which they were disclosed unless the court gives permission, the disclosing party consents, or the document has been read in open court. This restriction is called the implied undertaking, and the privilege-log-review skill in the litigation-legal plugin attributes it to CPR 31.22.